`sshHostProgramsPreinstalled` is a Claude Desktop key for SSH remote sessions. Set to `true`, it makes the app upload neither the remote server nor Claude Code and run both from `/usr/libexec/claude-desktop-ssh`, a folder on the host that root owns. It requires Claude Desktop 6.6395.0 or later, or 6.6395.1 or later on a Mac, and the app then refuses hosts that aren't Linux. The key doesn't restrict other code that runs under the SSH user's account, so it isn't a security boundary against that account.